A volunteer fire department is commissioning a study aid for its recruits, built in Java on Claude Fable 5.2 (`claude-fable-5-2`). The developer expects that a declined question will be picked up by another model automatically, and so has written nothing to handle it.

On the Claude API, refusal fallbacks (other models that take over a refused request) are opt-in. Without them, a refused `claude-fable-5-2` request simply stops. New Claude Fable 5.2 code should include the server-side `fallbacks` parameter by default. It is a beta feature: it goes on the beta messages call with the header `server-side-fallback-2026-07-01`.

```java
import com.anthropic.models.beta.AnthropicBeta;
import com.anthropic.models.beta.messages.MessageCreateParams;

MessageCreateParams params = MessageCreateParams.builder()
    .model("claude-fable-5-2")
    .maxTokens(16000L)
    .fallbacksDefault()
    .addBeta(AnthropicBeta.SERVER_SIDE_FALLBACK_2026_07_01)
    .addUserMessage(question)
    .build();
```

These params are sent through `client.beta().messages()`. Providers without server-side support use the client-side `BetaRefusalFallbackInterceptor`.